**Q: I'm writing a thin HTTP wrapper around the call that fetches a single work item from a self-hosted environment. Which Anthropic-specific headers should it let callers set?**

The Claude API's beta Get Work Item endpoint, `GET /v1/environments/{environment_id}/work/{work_id}`, accepts three, and all of them are optional:

- `anthropic-version`, a string
- `anthropic-beta`, an array of `AnthropicBeta` values
- `anthropic-workspace-id`, a string

In your wrapper, model `anthropic-beta` as a list and the other two as single strings. The example requests for this endpoint send `anthropic-version: 2026-10-21` and `anthropic-beta: managed-agents-2026-04-01`. The Claude Platform on AWS example also sends `anthropic-workspace-id`. Authentication is separate from these three headers, and on the Claude API it uses a Claude API key.